Oksana removed her backup provider from the ID map for Claude Opus 4.8, expecting the Claude apps gateway to stop sending that model there. During the next failover, the backup still served those requests.

That is how built-in Claude models route. In `gateway.yaml`, `upstream_model:` maps upstream names to model IDs. On an upstream with no `models` or `groups` list, the gateway tries built-in models in order, and where the map has no entry it uses the provider's default ID. When the provider has a default ID for a built-in model such as `claude-opus-4-8`, the map decides which ID an upstream receives, not whether the upstream is tried.

To really exclude the backup, she can give it a `models` list, so it is tried only for those models. A custom model `id` also works, since it skips upstreams absent from its map.